Questions about deliveries, returns, store policy, or a past order get answers drawn from the company's own order and policy systems. To make that possible, the developer writes one implementation that wraps six services: fulfillment, order, policy, cart, catalog, and preferences. What gets implemented is the backend interface of the shopping agent, the customer-facing agent of Claude for commerce, an open-source reference blueprint built on Claude.